The founder of a small analytics startup asks Claude to target buyers who fit her market, and she wonders how it would know who those buyers are. The Common Room plugin's contact-actions skill calls this knowledge "company context": what the user's company sells and who it sells to, its ICP (ideal customer profile). Claude is told to load it only when a step uses fit, ICP or positioning, and to skip it for plain lookups. The first place to check is `Me.company`, which gives the company's name, domains and a summary. If that is empty, Claude looks the company up as an Organization, then searches the web. Only when neither helps does it ask her directly, and it asks once per session. Her request depends on fit, so the context gets loaded; looking up one contact would not require it.